An online bookshop has two features on the Claude API. One suggests a shelf category from a few lines of instructions and a title. The other answers staff questions against a very long cataloguing manual. The developer enabled prompt caching, which lets a call skip reprocessing the unchanged opening of a prompt, on both. Only the manual feature got visibly faster.

That outcome is expected. The time that caching saves grows with the part of the prompt that is cached. On a long prompt such as the manual it can be large. On a short prompt it can be too small to measure, even where the cost saving is large.

For the category feature, where the seconds did not move, caching is not a way to cut latency. Whether to keep it there is a cost decision, and the developer looks at other changes for speed.